A university library exposes its room-booking system to several agents through one MCP server. To tell callers apart, a developer added an "agent name" argument to each tool, but the model fills it in, and any agent could write any name there.

On a self-hosted Claude Managed Agents server, agent tokens solve this. The server sends a token along with an agent's MCP calls, and the receiver, here the booking system, uses it to verify which agent is calling. Each token is signed, so the receiver checks a signature instead of trusting a name typed into an argument. Each token is also short-lived.

Agent tokens are optional and exist only on self-hosted servers. The hosted Claude Managed Agents service doesn't offer them.